"Why can the whole team see that?" Gareth, a school sports coordinator, had asked Claude in the staff Slack channel to list his Saturday fixtures from his calendar. He assumed that an answer drawn from his own account would appear only to him.

The calendar is a personal connector, a tool added to his own claude.ai account, and only Gareth's requests can use it. Results are different. In Claude Tag (Claude in Slack), whatever Claude posts back to a channel thread is readable by everyone there, like any other work Claude does in a channel. To look first, Gareth chooses **Allow with review**, and Claude holds every result until he approves it. With **Allow**, Claude holds only what a sensitive-content check flags. That check is a screen, not a guarantee, and it doesn't consider whether other people in the channel have the same access he does.